**Which tools in the 8am MyCase plugin attach clients, companies or staff to records?**

The 8am MyCase plugin, which connects Claude to 8am's MyCase legal practice management software, lists six tools whose names describe this kind of linking. For clients there are `add_clients_to_case` and `add_clients_to_company`. For companies there is `add_companies_to_case`. Staff are covered by three: `add_staff_to_case`, `add_staff_to_event` and `add_staff_to_task`. Alongside these, the plugin offers `convert_lead` for leads. Users don't have to name the tools, since they make requests to Claude in plain language. Adding and updating records through Claude is available on the Advanced MyCase plan, and each request runs under the signed-in user's MyCase permissions.